**Three ways to control which remote MCP tools Claude sees**

A developer connecting a remote Model Context Protocol (MCP) server to the Messages API may want to permit a short list of tools, exclude a few unwanted ones, or give an individual tool its own settings. These are allowlisting, denylisting and per-tool configuration, and the beta MCP connector supports all three through MCPToolset objects in the `tools` array. That pattern belongs to the `mcp-client-2025-11-20` header. Requests still on the deprecated `mcp-client-2025-04-04` configure tools inside the server definition and gain this added flexibility by migrating.